**`ParticipantCutoutShape` in the Zoom Layers API**

`ParticipantCutoutShape` lists the shapes in which the Zoom Layers API can show a participant's video. `"person"` (v5.9.3+) cuts out the background with AI segmentation. `"rectangle"` (v5.11.0+) is a rounded rectangle. From v5.11.3 there are also `"standard"` (full uncropped video), `"circle"`, `"square"` and `"verticalRectangle"`. The Zoom plugin's reference in anthropics/knowledge-work-plugins says that all shapes have 30px rounded corners except `"standard"`, whose corners are squared.

```typescript
type ParticipantCutoutShape =
 | "person"
 | "standard"
 | "rectangle"
 | "circle"
 | "square"
 | "verticalRectangle"
```